**What the user sees for each choice in a clarifying question**

When Claude Code presents a choice to the user, it pairs a brief display text of one to five words with an explanation of that choice's meaning. A choice may also carry content that is rendered once the user focuses it. In the Python Agent SDK these are the option fields of the `AskUserQuestion` tool: the short text is `label`, the explanation is `description`, and the focus-time content is the optional `preview`.

```python
{
    "label": "Use tabs",
    "description": "Indent the generated files with tab characters",
    "preview": "def main():\n\tpass",
}
```